A developer converts a spreadsheet-analysis agent so that Claude's API holds the conversation between turns. His old loop appended Claude's tool call and then the tool's output to the outgoing list. He kept that habit, and now each follow-up that opens with Claude's last reply returns an error.

With message threads (beta) on the Claude Messages API, the thread already contains Claude's reply, and a message that the thread has must never be sent again. A continue request that starts with the previous response, as stateless code would send it, is rejected.

The new messages usually start with a `user` message: either the person's next turn or the `tool_result` blocks answering the previous response's `tool_use`. He should keep appending Claude's replies to his own saved history, which he needs for replays, and build the `messages` of each continue request only from what came after that reply.